**Q: My `/deploy` custom command in Claude Code needs a helper script alongside it. How?**

Convert the command to a skill. In Claude Code, a command that needs more than one file should become a skill, which is a `SKILL.md` file of instructions that can have supporting files such as scripts. For your case, move the command file like this:

```text
from: .claude/commands/deploy.md
to:   .claude/skills/deploy/SKILL.md
```

The name of the folder becomes the command. Because the folder here is called `deploy`, you still type `/deploy` to run it. Commands that don't need extra files can stay where they are, because existing `.claude/commands/` files keep working.